**Q: I publish a Claude Code plugin marketplace, and some users get it through Claude Desktop. How can I find out ahead of time whether Desktop will refuse my names?**

Run the plugin validator:

```
claude plugin validate
```

Claude Code 2.1.221, released August 4, 2026, added warnings to this command for names that Claude Desktop's managed marketplace sync would reject. The check covers both kinds of name: the marketplace's name and a plugin's name. If a warning appears, you have the chance to rename the marketplace or plugin before the sync turns it away. Because the warnings arrived in 2.1.221, validate with that version or a later one; `claude --version` shows what you have installed.